**Q: What makes the `claude-api` skill kick in on its own?**

Three triggers activate this Agent Skill automatically:

1. Your code imports an Anthropic SDK: `anthropic` in Python or `@anthropic-ai/sdk` in TypeScript/JavaScript.
2. You ask Claude to build, debug or optimize something with the Claude API, an Anthropic SDK or Managed Agents (beta).
3. You add, modify or tune a model reference or a Claude feature in a file. The features are prompt caching, adaptive thinking, compaction, tool use, batch, files, citations and memory.

It stays inactive for general programming tasks, for ML or data-science work, and for code that imports other AI SDKs, such as OpenAI's.